**Tutorial: one-line summaries of Claude Managed Agents tool calls in TypeScript**

An operator console benefits from a short description of each tool call. Two fields supply it. `evaluated_permission` holds the outcome of the permission check, and `evaluation.type` names the policy that produced it, such as `always_allow`, `always_ask` or `auto`. Because not every event has an `evaluation` object, the function below treats it as optional. It works on the event's parsed JSON.

```typescript
function summarize(event: any): string {
  const outcome = event.evaluated_permission ?? "not reported";
  const policy = event.evaluation?.type ?? "no evaluation";
  const reason = event.evaluation?.evaluated_permission?.reason_code;
  if (event.type === "agent.custom_tool_use" && outcome === "allow") {
    return `ours to run (${policy})`;
  }
  return `${outcome} (${policy}${reason ? ", " + reason : ""})`;
}
```

The early return covers custom tools, which the application itself executes. For them, `"allow"` is clearance to run the call and not a report that it has run, so the summary avoids suggesting completion. The `"not reported"` fallback exists because some `agent.custom_tool_use` events have no `evaluated_permission`.

Try it on a denied shell command:

```typescript
summarize({
  type: "agent.tool_use",
  name: "bash",
  input: { command: "rm -rf /workspace/reports" },
  evaluated_permission: "deny",
  evaluation: {
    type: "auto",
    evaluated_permission: { type: "deny", reason_code: "high_risk" },
  },
});
// "deny (auto, high_risk)"
```

The line reads in order: the call was denied, the `auto` policy decided, and the server evaluated the call as high-risk. The output contains the raw `reason_code`, so keep it on the operator console and away from end users.